Visibility into tool work has to be requested when your application depends on it. Claude's latest models are less verbose than earlier ones and might move from one tool call straight into the next step with no spoken recap. If a user of your file-organizing agent should learn what was moved or renamed, instruct Claude to provide a quick summary of its work after it completes any task that involves tool use. Some models differ from these defaults, so also check the prompting guide for the one you run.